CLAUDE.md, the guidance file that Claude Code loads at launch, is meant for softer conventions and is the wrong home for hard lines that must never be crossed. Claude respects a rule written there most of the time, which falls short for something as dangerous as "never push to main." A rule of that kind belongs in a pre-tool-use hook, which is code that runs before Claude takes an action and can block it. Before adding any rule to CLAUDE.md, ask whether it is guidance or a hard line.